**Do beta headers need cleanup when upgrading Claude Opus 4.7 to Claude Opus 5.6?**

Yes. Go through the beta headers that your Messages API requests send, and remove the ones that Claude Opus 5.6 doesn't need. The step applies when you start from Claude Opus 4.7, Opus 4.6, Opus 4.5 or Opus 4.1. It isn't listed for Claude Opus 4.8, Opus 5, Opus 5.5, or Claude Sonnet 5 or later. Be selective: the goal is to drop the headers that the new model has no need for, which is different from deleting all of them. Test the trimmed requests in a development environment before you switch production traffic.